A log line that starts `filled Secret cma/cma-environment` shows that a self-hosted Claude Managed Agents install on Kubernetes has stored the key for its `default` environment. You see it with `kubectl -n cma-server logs job/cma-server-environment-default`. The job is in the `cma-server` namespace, while the Secret that it fills, `cma-environment`, is in `cma`. Both the environment and the stored key result from installing the server chart:

```bash
helm install cma-server kubernetes/server/chart --namespace cma-server -f cma-server-values.yaml --wait
```